# Time in the Claude for Manufacturing Config Profile

The Claude for Manufacturing plugin keeps a plant's setup in a Markdown config profile that its skills read by heading match. Two parts of that profile deal with time, and each guards against an error that would otherwise pass unnoticed.

The first is the `### Source clocks` table, which the profile calls "the highest-risk configuration in the plugin." It follows `time-config.md` and gives every data source a row under five columns:

```markdown
| Source | Timezone | Zone-aware | Observed skew | Checked |
|---|---|---|---|---|
| MES production export | America/New_York | no, naive | +1h vs NetSuite | 2026-09-08 |
| Historian export | UTC | yes, +00:00 | none | 2026-09-08 |
| Quality export | America/New_York | no, naive | not checked | — |
```

Sources never share a row. Two exports landing in one folder can carry `-04:00` and `+00:00`, and merging them would conceal that difference. A source nobody has asked about yet is still listed separately, marked "not checked." A non-zero skew, such as the one-hour offset in this example, remains in the table as a finding rather than being corrected away.

The second part is the site structure. Values in the profile's top-level block are shared. Values in a `### Site:` block, such as timezone, shift pattern, production day start, vocabulary or capability, are overrides that win for that site alone, and a site inherits whatever its block does not restate.

This arrangement exists so that one plant's shift boundary is never silently applied to another. The profile directs skills to look in the site block first and fall back to the shared value only afterwards. When a run covers more than one site, the skill is told to ask which site is meant instead of resolving to the default.